To put a file that Claude has generated straight into Google Drive, code execution and file creation must be enabled. The connector that does the saving also accepts uploads of every file type, converting them to Google formats if that option is used. Creating folders and sharing, moving, or trashing files go through it too, and outside Auto mode those last three actions each wait for the user's approval by default. That connector is Google Drive, one of Claude's Google Workspace connectors.